A developer advocate rehearses a conference demo, and Claude Code stops to ask whether she trusts the folder. It also asks about a submodule, and her VS Code chat won't start in her home folder.

Claude Code 2.1.341 tightened folder trust in three places.

Demo mode (`IS_DEMO`) and background sessions now ask for folder trust. To skip the question, she sets this value to `true` in `~/.claude.json`, using `/` in Windows paths:

```
projects["<path>"].hasTrustDialogAccepted
```

Claude also asks before it uses a worktree of another repository, such as a submodule, that she hasn't trusted.

In VS Code, chats start only in folders that she trusts, and this includes her home folder. She has to trust a folder before a chat will start there.